A legal operations lead's team keeps some material in Google Drive and the rest in Microsoft 365. When a new regulation needs analysis, someone downloads files and pastes excerpts into a chat window by hand.

Connectors in Claude Cowork let Claude work directly with those systems. The rule is one connector for each tool she wants Claude to use. For regulatory analysis, the options include Google Drive, Microsoft 365 and CoCounsel Legal (Thomson Reuters), each added by choosing Connect. She would connect Google Drive and Microsoft 365 separately, since they are two tools, and add CoCounsel Legal if she wants the brief grounded in authoritative content with citations she can verify. Permissions and access stay under her control.